To let learners observe firsthand how a change to a prompt can alter what Claude returns, Anthropic's course on prompt engineering with Amazon Bedrock sets aside space for free experimentation with each lesson's own examples. That space appears at the bottom of every lesson. In the Prompt Engineering Interactive Tutorial - Bedrock Edition, it carries the name "Example Playground."